**One handler that saves every credential it receives**

After a customer approves a board-game rules assistant, its callback code trades the approval code for tokens and files whatever comes back as that customer's personal credential. The same function runs for every customer, old or new.

That shortcut is wrong for one group under Linked billing, the Claude Platform beta that charges a product's Claude usage to the customer's own Claude organization. If the approval covered only the deprecated scope `org:billing_attribution`, the code exchange does return an `access_token`, yet it isn't a customer's own access token, and the app must not use it as one. The handler should branch on the scope that was approved. Customers on the deprecated scope are billed only as the operator service account, the back end's own identity, until they approve again with `billing:attribution offline_access`.